Four settings control the traces that an Anthropic OpenTelemetry destination receives. What the spans contain is the string `content_mode`, and whether traces arrive at all is the Boolean `enabled`. A full URL for the collector's traces endpoint goes in the string `endpoint_url`, while the number `max_content_bytes` bounds the content of one span. In the Anthropic Terraform provider, all four are optional and sit inside `traces` on the `anthropic_beta_telemetry_destination` resource.